The new name and nothing else is the only output that clears you to delete a leaked connect token's old Secret on a Helm-installed Claude Enterprise MCP tunnel. A second name, or no sign of the new one, means you stop there. Wait until all old pods are gone and each new one is Ready (connected to Anthropic). Then this command, with your own install name if it isn't `mcp-tunnel`, prints the Secret behind each pod's `TUNNEL_TOKEN`:

```bash
kubectl -n mcp-tunnel get pods -l app.kubernetes.io/instance=mcp-tunnel,app.kubernetes.io/component=gateway \
  -o jsonpath='{..env[?(@.name=="TUNNEL_TOKEN")].valueFrom.secretKeyRef.name}'
```